Which geo serves the model requests of a Claude Managed Agents (beta) agent? With no pin, the answer can shift over time, since every request follows the workspace's default inference geo at the moment of serving. Fixing the answer to `"us"` or `"global"` takes a pin, placed in the agent's `model` object alongside `id`. The key for the pin is `inference_geo`, which appears as `inferenceGeo` in the Java and PHP SDKs and `InferenceGeo` in the C# and Go SDKs. Not every model supports a pin, and setting one on an unsupported model returns a 400 error.